Developers who instruct Claude in the prompt to reproduce direct quotes from a document may be able to spend less on the Claude API. The alternative is the citations feature, which attaches supporting passages to Claude's claims. Savings are possible because those passages come back in the `cited_text` field, and that field adds nothing to the output token total.